Marcus is drawing up selection criteria for a company-wide AI platform. His colleagues range from strategy consultants to analysts to software developers, and he wants to see what a similarly mixed firm weighed.

Quantium, whose teams work on strategic consulting, advanced analytics and software development, chose Claude Enterprise as its enterprise AI platform. It needed a partner that matched this range of expertise and met strict requirements for security and ethics. Anthropic's case study lists five reasons Claude Enterprise stood out: exceptional performance on complex analytical problems, advanced reasoning for technical challenges, industry-leading data privacy protections, a strong commitment to responsible AI development, and versatility across business and technical work. Marcus can use those five headings as a starting list, noting that the assessments are the ones reported in Anthropic's case study of Quantium's choice.